**The `content` array in a tool result**

`content` is the required array that a custom tool's handler returns in the Claude Agent SDK, in both Python and TypeScript. It holds result blocks, and each block has a `type` of `"text"`, `"image"`, `"audio"`, `"resource"`, or `"resource_link"`. Images and files are returned with `image` or `resource` blocks. A text result in Python looks like this:

```python
{"content": [{"type": "text", "text": "Temperature: 62°F"}]}
```